# The patch review in the Claude Security plugin

Claude Security is a plugin for Claude Code, published in the anthropics/claude-plugins-official repository on GitHub. It puts a team of agents to work scanning a codebase for vulnerabilities, and it can turn confirmed findings into suggested fixes delivered as patch files that the user reviews and applies. The plugin also has a patch review, in which a reviewer examines such a change. Its instructions are kept in the plugin's file `skills/claude-security/specs/patch-review-brief.md`. The reviewer's dispatch names that file, and the file is itself treated as part of the dispatch.

The brief narrows the review to a single question: "what can an attacker do with this change in place that they should not be able to". Two answers count. The change may open a path for an attacker, or the exploit described in the finding may remain reachable by a different route even with the patch in place.

That narrow scope excludes something on purpose. While reading the code, a reviewer may notice a weakness that existed before the change and has no connection to the finding being fixed. The brief assigns such a weakness to a scan and does not accept it as an objection to the patch.

Being out of scope as an objection does not mean going unreported. The user receives only the closing lines of the reviewer's reply, which are the numbered attack-path lines and the final `PATHS:` count. For that reason each concrete attack path that the reply describes needs a numbered line of its own, and this includes a pre-existing, unrelated path, which the brief labels `set_aside`.